**Swapping the header is only half of the migration**

A maintainer replaces the old beta header in code that was written for an early preview of adding and removing Claude's tools between turns, and considers the job finished. The preview's block shapes are deprecated as well, so the message content must be rewritten too. A complete update sends either `mid-conversation-tool-changes-2026-07-01` or `inline-tools-2026-09-15` and expresses every change as a `tool_addition` or `tool_removal` block on a system message.